**Q: How does the setup with one "boss" agent and several helpers work, and what jobs suit it?**

Anthropic's April 2026 article on multi-agent coordination patterns calls it orchestrator-subagent, and hierarchy defines it. A lead agent, the orchestrator, plans the work. It may handle some subtasks directly while dispatching others to subagents, then synthesizes the results they return into a final output. Anthropic recommends the pattern when task decomposition is clear and subtasks have minimal interdependence. Its example is automated code review: a pull request needs checks for security vulnerabilities, test coverage, code style and architectural consistency. The orchestrator sends each check to a specialized subagent, collects the results and synthesizes a unified review.